# How to get the Agent SDK workshop running

Anthropic's Agent SDK workshop (the `anthropics/agent-sdk-workshop` repository) runs Python agents on the Claude Agent SDK. These steps prevent the usual startup errors.

**1. Confirm the Python version.** The SDK uses `X | Y` union syntax, which needs Python 3.10 or newer. A "SyntaxError" from `agent.py` probably means Python 3.9 or older.

```bash
python --version
```

On a machine with several versions, call one explicitly, such as `python3.10` or `python3.11`.

**2. Install the requirements into the environment you will run.**

```bash
which python
which pip
pip install -r requirements.txt
```

The first two commands show whether `python` and `pip` belong together. "No module named 'claude_agent_sdk'" appears when the install was skipped or went into a different environment. With pyenv, conda or a virtualenv, make sure the right one is active.

**3. Create the `.env` file, which holds your API key.**

```bash
cp .env.example .env
```

Edit the copy. Skipping this step is the most likely cause of "ANTHROPIC_API_KEY is not set". Next in likelihood is typing the key into `.env.example`, which is only a template, and after that comes moving `.env` out of the repo root, where it is loaded from.

**4. Write the key line exactly.**

```
ANTHROPIC_API_KEY=sk-ant-...
```

Quotes around the value or spaces after it can trigger the same error.

**5. Verify.**

```bash
./workshop check
```

This command confirms that the key is set. It also detects most of the workshop's common problems automatically, so run it first whenever something breaks later.